**`customUrl`**

`customUrl` is a string field of a `websearch` entry in the `managedMcpServers` key of Claude Desktop on 3P, the entry that enables the bundled web search connector. It names a POST endpoint that accepts `{q}` JSON and returns a `results[]` array. The app uses the field only when `provider` is `custom`.

```json
{
  "name": "web-search",
  "server": "websearch",
  "provider": "custom",
  "customUrl": "https://search.example.com/query"
}
```